If a listener's handler throws while new mail is being processed in the email-agent demo (Anthropic's claude-agent-sdk-demos repository, TypeScript), the error is caught and logged, the other listeners still execute, and the sync does not fail. Handlers run sequentially rather than in parallel, each receiving the event data and its own newly created context, and only listeners whose `config.event` equals the event type are invoked. The method responsible is `ListenersManager.checkEvent`, which the sync code calls for every new email:

```typescript
await this.listenersManager.checkEvent("email_received", email);
```